Typing his manifest from memory, Tomás wrote `mcpservers` in lowercase, and because his hooks were still new he tucked them under the `experimental` object. Validation in the Claude plugin directory's developer portal now blocks his warehouse-inventory plugin.

In `plugin.json`, the plugin's manifest, certain keys declare the plugin's components. Two rules apply to them, and breaking either blocks submission. They must be spelled exactly as the plugins reference spells them, for example:

```
hooks
mcpServers
```

They must also stay out of the `experimental` object. The finding has no title, so the report states the rule in words. Tomás corrects the key to `mcpServers`, moves `hooks` out of `experimental`, pushes, and selects **Re-validate**, since the earlier report covers only the commit that validation read.